**Why `mkstemp` plus `os.replace` for one tiny JSON file?**

*Reviewing a Python PR for Linked billing token rotation. A plain `write_text` looks shorter to me.*

The shorter version rewrites the file the agent is using, so the agent could read half of it. With Linked billing (Claude Platform OAuth beta), a customer's refreshed access token goes into a new `0600` file, which is then renamed over the old credentials file. Each call has a role: `tempfile.mkstemp` creates the temporary file with mode `0600`, `os.fdopen` and `json.dump` fill it, and `os.replace` swaps it in. Run it in the sandbox as the agent's user:

```python
body = {"type": "oauth_token", "access_token": token, "expires_at": expires_at}
handle, temporary_path = tempfile.mkstemp(dir=credentials_dir)  # mode 0600
with os.fdopen(handle, "w") as temporary_file:
    json.dump(body, temporary_file)
os.replace(temporary_path, credentials_dir / f"{profile}.json")
```